**Secrets inside a Claude Desktop export**

Passwords or API keys could end up in a Claude Desktop export from a third-party deployment when they sat in the exported content: attached files, projects and project files, memory, scheduled tasks, saved skills, uploaded plugins, some preferences or local MCP servers. Not exported were sign-ins and the variable values of those servers. Version 4.23118.0 made this change to `claudeAiImport.exportEnabled` on 2026-11-05.